A beekeeping-supplies wholesaler has one systems administrator, who has asked for a plain list of what he would own if the order-reconciliation agent ran on company infrastructure, and whether upgrades would arrive on their own.

Self-hosted Claude Managed Agents runs on your own infrastructure, which can be a cloud account or an on-premise data center. The unit he would look after is a deployment: one or more servers, their database, and your sandboxes, the isolated workspaces where the agent's tools run commands and work on files.

His list has three duties. He runs the server, the database, and the sandboxes. He secures all of them. He also installs each release himself, so upgrades need a place on his calendar. The model is not part of that list, as it runs at Anthropic or at a provider that the company chooses.